**Causes of `Ask your admin to check Claude’s installation on <host>`**

`Ask your admin to check Claude’s installation on <host>` is shown by Claude Desktop, on devices with `sshHostProgramsPreinstalled` on, when preinstalled programs on an SSH host fail their startup check. Its causes include these:

* A file or a parent folder doesn't meet the conditions for the installed files.
* The SSH user can't run the file.
* The build is for another processor or C library.
* An application allowlist on the host doesn't trust the file yet.
* Claude Code reports a version that differs from its file's name.